An organization whose members upload skills to Claude, meaning folders of instructions, scripts, and resources for specialized tasks, may want those uploads checked for malicious content. On the Enterprise plan, the organization can switch on a check that examines both skills and plugins that have been uploaded. This option is called skill scanning.